**Q: Our billing account hit zero in Claude for government and one of my analysts is getting requests refused on a deadline. Can I unblock her before new credits arrive?**

Yes. Move her to an Anthropic-managed seat tier and she'll be working again. When the billing account's balance runs out and requests are refused, people on Anthropic-managed seat tiers keep working. It's usage on self-managed seat tiers that draws directly from the account's balance. Moving one person doesn't refill the account, though. The spend-alert banner remains until Anthropic adds more credits, or until everyone is on Anthropic-managed tiers and your self-managed tiers are deleted. For the credits themselves, contact your tenant administrators, who arrange funding with Anthropic.